**Version and beta problems behind a Plugins API `400`**

Four problems with versions and betas can make a Plugins API request from a Claude Enterprise organization fail with `400`:

- The `anthropic-version` header is absent or invalid.
- One of the betas sent is unknown to the API.
- The organization lacks access to a beta that was sent.
- Two of the betas sent conflict with each other.

All four causes apply to requests that do not send the beta named `ce-plugins-2026-09-01`.